What is being listed decides how a client pages through Anthropic's Compliance API. Users, roles, role permissions, groups, group members, organizations, projects, and project attachments sort in an endpoint-specific order and return `next_page` for the `page` parameter. Local and remote sessions (newest first) and session messages (oldest first by default) work that way too, under the page-token scheme. Activities, newest first, and chats and chat messages, oldest first, return `first_id` and `last_id` for `before_id` and `after_id`, which is the cursor scheme. A file is requested individually by its ID, without paging.